Finance at a regional cinema chain issued one Claude API key that is not tied to any single workspace, along with an identifier starting `wrkspc_` for the showtime-blurb project. The Python developer has both strings and cannot find where the second one goes.

It travels as an HTTP header. In the Anthropic Python SDK, the client constructor takes a `default_headers` argument, a dictionary of header names and values. For a key that is not scoped to one workspace, the workspace ID is supplied there under the name `anthropic-workspace-id`:

```python
import anthropic

client = anthropic.Anthropic(
    default_headers={"anthropic-workspace-id": "wrkspc_..."}
)
```

The developer replaces `wrkspc_...` with the real ID. No key appears in this code, because the client still resolves credentials from the environment, for example from `ANTHROPIC_API_KEY`.